**`watch` and `listLabels` in Google Drive API v3**

`POST /files/{fileId}/watch` subscribes to a file's changes through a push channel. It has one condition: the caller needs a publicly reachable webhook. `GET /files/{fileId}/listLabels` lists the labels applied to a file. The google-drive-api skill's endpoint reference, in the google-drive plugin of anthropics/claude-tag-plugins, includes both among the Files endpoints.

```
POST /files/{fileId}/watch
GET /files/{fileId}/listLabels
```